"Is the head stuck?" is the second first check in the example merge-queue triage reference, a fictional worked example in Anthropic's On-Call Kit (anthropics/oncall-kit). The head is the pull request (PR) at the front of the merge queue. According to the reference, the queue processes PRs in order, so one unmergeable head PR looks like a systemic stall. The check examines that PR's own status and how long it has held its position at the front.